**Q: I thought humans couldn't touch check runs on GitHub. So how could anyone fake the `review-crew / people` check from Anthropic's pr-review-crew quickstart?**

People cannot create or edit check runs, and only apps can. The gap is in which app does it. Every workflow in a repository runs as the same GitHub Actions app, so the crew's workflow and any other workflow share one identity. The CI README for pr-review-crew, in the claude-quickstarts repository, spells out two consequences. Anyone who can push a branch can add a workflow that sets `review-crew / people`, the crew's approval-counting check, on any pull request. A fork's workflow runs can also set it on the fork's own commits.